At a veterinary clinic, a scheduling agent built on Claude Managed Agents can look up open slots and cancel appointments through custom tools that the clinic's application runs. The developer wrote a home-made confirmation step, because the front desk wants to sign off on every cancellation.

Permission policies cover this. Claude Managed Agents added them to custom tools on December 9, 2026. Setting `always_ask` on the cancel tool lets you approve each call yourself. Setting `auto` on the lookup tool has the server check each call. The application still carries a duty: it must run only the calls that are allowed.

The same release changed what the API returns. Responses began showing `always_allow` on custom tools that have no policy. If the clinic manages its agent with the `ant` CLI, it needs to update `ant` before its next `ant apply`.